**We're on Claude Enterprise and I'm the Primary Owner, so MCP tunnels should be included. Why is there no Tunnels page in my settings? Which toggle am I missing?**

There is no toggle to find, because the Enterprise plan alone doesn't enable the feature. MCP tunnels, which connect private Model Context Protocol (MCP) servers to claude.ai, become usable only after your organization gets access. Anthropic turns them on for each organization separately, and no one in your organization can do it in claude.ai.

Ask your Anthropic account team, which is the only route, and include your organization ID from **Organization settings > Organization and access**. Once access is granted, members with the Owner or Primary Owner role see **Tunnels** in **Organization settings**.